Summaries keep failing in a scientific literature-review agent that streams its responses and runs at high effort settings. Each failed attempt returns empty `content` with `stop_reason` set to `max_tokens`, which means that the summary was cut off and no block was produced.

The agent uses on-demand compaction on the Claude API (beta `compact-2026-09-04`), and the compaction request needs a generous output allowance. The general guidance is `max_tokens` of 16,000 or more. Streamed requests at the top effort levels need more: 64,000 at `xhigh` effort, and the model's output limit at `max` effort.

For a streamed compaction request at `xhigh`, the relevant fields are:

```json
"compaction": {"type": "summarize"},
"max_tokens": 64000
```

The agent should choose this value per compaction request, based on effort and streaming, and not inherit it from its normal turns.